A commercial print shop wants to recover a client's formatted brochure brief. The only known copy is the Word document that an account manager attached to a Claude Enterprise chat. The developer downloads it and gets plain paragraphs, with the layout gone and a size that does not match the upload.

The download did not fail. claude.ai stores some chat attachments as extracted text, including some Word, PowerPoint and PDF uploads. For those attachments the Claude Compliance API does not have the original file, and the file content endpoint returns the extracted text.

The wording of the brief is recoverable this way, while the formatted document has to come from the client or the manager's own storage. Because only some uploads are stored as text, a download script should check what it received before saving it under a `.docx`, `.pptx` or `.pdf` name.